**When Claude for Financial Advisors reads its provider files: a sequence**

In Anthropic's Claude for Financial Advisors plugin, the `providers/` directory has one folder per provider, holding what is particular to asking that provider's system. Nothing in it is attached when a skill loads, which separates it from the shared passages in `partials/`. The files are read at these moments instead.

**Just after a system is connected.** The onboarding skill reads the folder of each system that the advisor has just connected. It looks for an example to show a new advisor, one that needs no client data, such as `providers/cais/new-advisor-example.md`.

**Before reading a connected system.** `source-extract` makes the plugin's reads of a connected system. It lists `providers/` before its first call, then reads the folder for the system it was sent to.

**Before searching research.** `research-read` searches a connected research platform for the topics that a skill hands it. It follows the same routine for that platform.

**After a meeting.** The post-meeting skill makes one search for the piece that a meeting's action item names, and it reads the research provider's folder before that search.

**When an advisor asks to see a cited source.** A skill whose output carries a provider's citations tells its lead to read the provider's files at this point too.

The repository's contributing guide reduces these cases to three triggers and allows no others: a skill reads that provider, shows a source the provider cited, or shows what the provider offers once connected.